**Q: I'm new to Claude Code and inherited a project with hooks set up somewhere. Can I see and edit them from inside the terminal?**

You can see them there, but not edit them. Typing `/hooks` in a terminal session opens a read-only browser of your configured hooks, the handlers that run automatically at points in Claude Code's lifecycle. Select a hook to read the full text of what it runs and to learn where it's defined, such as the path of its settings file or the name of its plugin.

To look beyond what is already set up, select `All events` at the end of the list. That view shows every hook event, including the ones with no hooks configured.